Older Code conversations on Macs could be deleted permanently after the update to Claude Desktop v19.9903.0 (2026-12-10) if an administrator had left one key in place. The key was `cleanupPeriodDays`, and the advice was to take it out ahead of the update. It became active because Claude Code on macOS started honoring what sits under `Settings` in a `com.anthropic.claudecode` profile.